In some of a newsroom's channels, Claude's calls to the photo archive succeed. In others, the archive rejects them as unauthenticated. The trouble began after a developer added `photos.example.com` as a permitted domain, on top of the token already stored for it.

That addition is the likely cause. The Claude Tag API (beta, Claude Enterprise organizations only) accepts an allow entry, a kind of domain entry, that overlaps a credential. No error appears when it's added. But when a credential and an allow entry both match one of Claude's requests, the request can lose its credential in some channels.

The fix is to remove the allow entry for `photos.example.com` and keep the credential, which lists that host in `allowed_hosts`. Don't add an allow entry for requests that a credential's hosts and path prefixes already cover.